**Why nobody sees the message a declining hook wrote**

A developer writes an explanation to stderr, or puts it in a `reason` field, before refusing an MCP server's request for input, and then finds that the text reaches no one. The user doesn't see it, and the server gets only `decline`. Claude Code displays neither of those two outputs for this event. The behavior is part of how Elicitation hooks work, these being the Claude Code hooks that respond to MCP requests for user input.